To have real materiality thresholds recorded instead of working defaults, a user needs about 15 minutes of interview rather than 2. That longer session also collects an escalation matrix, a deal-team briefing cadence, an entity list with its compliance cadence, and house formats for consents and minutes, which are taken from seed documents (samples of the user's own work). It is the full setup path of the corporate-legal plugin in Anthropic's claude-for-legal repository, and `/corporate-legal:cold-start-interview --full` moves a quick-setup user onto it whenever they like.